An organization may want Claude Code (local mode) to quit rather than start when fresh server-managed settings can't be fetched. The HIPAA settings example in anthropics/claude-code configures that exit with the key `forceRemoteSettingsRefresh`. Sessions that don't fetch server-managed settings aren't subject to the check, and in sessions that do, startup is the only moment at which it runs.